Players in Hana's multiplayer Unity game can go back to the lobby and reload the level that hosts a video chat. She wants to know what should happen to the callbacks she hooked up the first time the level loaded. The Zoom plugin's Unity Session Join Pattern, in the anthropics/knowledge-work-plugins repository, attaches a handler for the Zoom Video SDK like this:

```csharp
zoomSdk.OnSessionJoin += HandleSessionJoin;
```

Two notes accompany the example. The first says, "Bind/unbind Unity event handlers during scene lifecycle." The second says, "Guard against stale handlers when reloading scenes." Binding means subscribing a method such as `HandleSessionJoin` to an event, and unbinding means removing that subscription. The sample method shows only the binding, so Hana writes the unbinding herself as part of her scene's lifecycle and guards against handlers left over from an earlier load.